Before writing "the API rejects X" in a pull request, a code comment or the text of an error, a contributor needs confirmation from the official API docs. Finding the claim in a bug report is not enough, and neither is finding it on a third-party page. The requirement belongs to the rules on comments and docs in the `CLAUDE.md` contributor guide of anthropic-sdk-typescript.